**Q: Can I trigger my Claude water tracker widget from the Action button, so one press logs a glass?**

Yes, through a control, which runs the widget's main action. Logging a glass of water is exactly that kind of action. To add the control, open Control Center, tap "+," and tap "Add a Control." Under Claude, choose "Widget action," then choose your widget. The same control works with the Action button or as a Lock Screen button.

Some custom widgets come without a control, and in that case you can ask Claude to add one. Custom widgets are a beta feature of Claude for iOS on the Pro, Max, and Ultra plans.